`BetaManagedAgentsAgentParams` is the typed way to reference an agent when creating a Claude Managed Agents session (beta) in the Anthropic Java SDK. It is constructed with the builder pattern `BetaManagedAgentsAgentParams.builder()...build()`. The other accepted option passes the ID directly as `.agent(agent.id())`, where `agent` is the object returned by `client.beta().agents().create()`. Either way, the referenced agent must already exist.